A website-migration tool on Claude Fable 5.1 marks a job as finished whenever a response ends. One day the last thing in a response is a status note saying that the response was cut off, and the dashboard shows a green check beside it.

The note is a progress update. These are short messages that Claude writes for the person watching an agent, delivered as thinking blocks. Their text is visible on the Messages API when `thinking.display` is `"updates"` and the request includes the `thinking-display-updates-2026-08-18` beta. An update normally sits right before the tool call it introduces, but an interrupted response can finish on an update that reports the interruption.

The tool should allow for a response whose final block is such a note. In that case the work is incomplete and needs continuing, so the dashboard should not treat the note as Claude's answer.